**Q: What's the difference between something like `/debug` and a regular built-in command in Claude Code? They both start with a slash, so I figured they were the same kind of thing.**

You type them the same way, but they work differently. `/debug` is a bundled skill, one of a set that ships with Claude Code and includes `/doctor`, `/code-review`, `/batch`, `/loop` and `/claude-api`. Bundled skills are prompt-based: each gives Claude detailed instructions and lets it orchestrate the work using its tools. Most built-in commands execute fixed logic directly instead.

To invoke a bundled skill, type `/` followed by the skill name, such as `/code-review`. Claude also invokes some bundled skills automatically when they're relevant. The commands reference lists both kinds together and marks bundled skills **Skill** in the Purpose column.